A red-teamer who finds a universal biological jailbreak of Anthropic's Constitutional Classifiers does not have to wait for a submission window before reporting it. The condition is that they have already been accepted as a participant on HackerOne. After that, reports can go in whenever they are ready, because Anthropic's Model Safety Bug Bounty Program runs on an ongoing basis.